The `actor` object in a List Academy Enrollments response identifies the member whose Claude Academy enrollment it is. For a user it looks like this:

```json
"actor": {
  "email_address": "user@example.com",
  "type": "user_actor",
  "user_id": "user_01WxYzAbCdEfGhJkMnPqRsTu"
}
```

Check `type` before reading the other fields, because other types can be added. List Academy Enrollments is a beta Claude API endpoint that takes an Admin API key with the `read:academy` scope. It is open to Claude Enterprise organizations only, and not to Claude Platform (Claude Console) organizations or organizations with HIPAA readiness enabled.